# Worked Example: APEXLEAF Through the ip-legal Clearance Skill

This walkthrough follows the instructions of the `clearance` skill in `ip-legal`, the IP Counsel plugin in Anthropic's anthropics/claude-for-legal repository. The user types the skill's own sample command, which quotes the mark, goods and jurisdictions. Typing `/ip-legal:clearance` alone would lead the skill to ask for the mark, goods, classes and jurisdictions.

```
/ip-legal:clearance "APEXLEAF for an outdoor apparel line, planned launch US + EU"
```

Claude is told to begin with the practice profile, the file describing the user's practice, and then run intake on the mark, goods or services, classes, jurisdictions and visual stylization.

Next comes the knockout check, which tests APEXLEAF for intrinsic bars: generic, descriptive, deceptive, geographic, surname, false connection, prohibited matter and functional.

The similar-marks search uses whatever is connected, such as Solve Intelligence, CourtListener, Descrybe or another available MCP connection. If nothing is connected, the output must say so, and the run continues with factor analysis only.

For that analysis, Claude is to walk the applicable circuit's likelihood-of-confusion factors (du Pont, Polaroid, Sleekcraft or other). Each factor is flagged and none is concluded. The skill never concludes "not confusingly similar," and uncertain points are flagged so the attorney decides.

The triage memo carries the work-product header for the user's role. When matter workspaces (per-matter folders, off by default for in-house users) are enabled, Claude loads the active matter's `matter.md` and writes to `~/.claude/plugins/config/claude-for-legal/ip-legal/matters/<matter-slug>/`. If no matter is active, it asks the user to run `/ip-legal:matter-workspace switch <slug>` or say `practice-level`. Other matters' files stay unread unless `Cross-matter context` is `on`. The memo ends with recommended next steps, plus a non-lawyer gate if the user's role is non-lawyer.